**What has on-demand compaction got to do with preserved thinking, and can we ship without it?**

Preserved thinking on the Claude API invalidates a replayed `thinking` block when earlier history changes. Keep-tail compaction and background compaction have no append-only client-side form unless you use on-demand compaction, which is the `compact-2026-09-04` beta. That beta is the route if you want those schemes to be append-only.

You can ship without it, since a compaction rewrite isn't required. Measure the scheme your product has today, pick `error` or `drop_block` for `prefix_mismatch_behavior`, and record the decision. For a summary you write yourself, a planned drop is an accepted use of `drop_block`, and removing the kept turns' thinking is the alternative.